**Q: Can Claude for Legal give me a freedom-to-operate opinion? I assumed that's what the FTO command in the IP plugin was for.**

No. In the ip-legal plugin of Anthropic's Claude for Legal repository (`anthropics/claude-for-legal`), `/ip-legal:fto-triage` performs freedom-to-operate (FTO) triage, and Anthropic describes it explicitly as "not an FTO opinion."

The plugin's trademark command is similarly preliminary. `/ip-legal:clearance` runs a first pass at trademark clearance, made up of a knockout search plus a look at similar marks.

Both commands follow the rule for all Claude for Legal plugins: every output is a draft for attorney review, not legal advice and not a legal conclusion. A lawyer reviews it, verifies it and takes professional responsibility for it.